An operations engineer, Lena, has the path for retiring one of her team's Claude agents on AWS but not the start of the address. Her script already exports `AWS_REGION` and `AGENT_ID`, and she needs to know which server to send the request to.

With Claude Managed Agents on Amazon Bedrock, Anthropic's example for the beta Archive Agent endpoint targets a regional AWS host, `https://bedrock.$AWS_REGION.amazonaws.com`. The region is part of the hostname, and the Anthropic path follows it:

```
https://bedrock.$AWS_REGION.amazonaws.com/anthropic/v1/agents/$AGENT_ID/archive
```

Lena's shell fills `$AWS_REGION` with the AWS region and `$AGENT_ID` with the unique identifier of the agent to archive. She sends a POST request to the resulting URL. The same `$AWS_REGION` value also appears in the example's signing option, `--aws-sigv4 "aws:amz:$AWS_REGION:bedrock"`, so one variable serves both places.